A publicly routable endpoint is the fix for an MCP server whose hostname resolves to an address that claude.ai connectors reject, such as a private or carrier-grade NAT address. The endpoint can be a cloud host with a public IP, a public reverse proxy, or a tunnel. Any of these gives Anthropic's infrastructure, where claude.ai connectors run, a way to reach the server over the public internet.